# Worked example: polling for self-hosted work with the Anthropic Rust SDK (beta)

A Rust program needs to ask an environment for self-hosted work and then act on what it receives. The beta resource for this is `client.beta().environments().work()`, and a work item is represented by the type `BetaSelfHostedWork`.

The program begins with `poll`, passing a `WorkPollParams` value named `poll_params`:

```rust
// GET /v1/environments/{environment_id}/work/poll
client.beta().environments().work().poll(poll_params).await
```

Awaiting this call gives `Option<BetaSelfHostedWork>`. Since the value can be `None`, the program handles both cases:

```rust
fn handle(polled: Option<BetaSelfHostedWork>) {
    match polled {
        Some(work) => { /* act on the work item */ }
        None => { /* no work item was returned */ }
    }
}
```

Three POST methods act on an individual item, each at a path below `/v1/environments/{environment_id}/work/{work_id}`:

- `ack(WorkAckParams)` posts to `/ack` and returns `BetaSelfHostedWork`.
- `heartbeat(WorkHeartbeatParams)` posts to `/heartbeat` and returns a type of its own, `BetaSelfHostedWorkHeartbeatResponse`.
- `stop(WorkStopParams)` posts to `/stop` and returns `BetaSelfHostedWork`.

To read or change the item itself, the program uses the path with no suffix. `retrieve(WorkRetrieveParams)` sends GET and `update(WorkUpdateParams)` sends POST to `/v1/environments/{environment_id}/work/{work_id}`, and both return `BetaSelfHostedWork`.

For a view across the whole environment, `list(WorkListParams)` calls `GET /v1/environments/{environment_id}/work` and returns `Page<BetaSelfHostedWork>`, and `stats(WorkStatsParams)` calls `GET /v1/environments/{environment_id}/work/stats` and returns `BetaSelfHostedWorkQueueStats`.